`ZoomVideoSDKShareStatus` values drive the Canvas API example in the Zoom plugin's Windows Video SDK guide. Start and Resume both lead to subscribing, and Stop leads to unsubscribing. On Pause the subscription remains active, and the app may show a "Paused" overlay. `SubscribeToShare` and `UnsubscribeFromShare` are the example's own helper methods:

```cpp
switch (status) {
    case ZoomVideoSDKShareStatus_Start:
    case ZoomVideoSDKShareStatus_Resume:
        SubscribeToShare(pShareAction, userName);
        break;
    case ZoomVideoSDKShareStatus_Pause:
        // The subscription remains active
        break;
    case ZoomVideoSDKShareStatus_Stop:
        UnsubscribeFromShare(pShareAction, userName);
        break;
}
```